In Anthropic's commercial-legal plugin (claude-for-legal repository), the nda-review skill will not let Claude issue GREEN unless the team's practice profile contains an attorney-reviewed `## NDA triage positions` section. GREEN, the route-to-signature result, is the only path to signature without lawyer review, so it cannot be issued against default or absent positions. The skill gives its reason in these words: "Issuing GREEN against defaults means a non-lawyer set the positions the next non-lawyer relies on."